In a CI pipeline, a Claude Code feature can be absent on run after run even though it appears on a developer's machine from the second launch onward. The difference is persistence. Some features turn on through flags fetched from Anthropic and saved locally, and a fresh container begins without the flags a previous session stored. For flag-gated features, each such run is a first session. This setup is the "clean environment on every run" case, and it covers any environment lacking the saved flags, not only CI containers.